A used-car dealership's sales assistant answers questions from a spec sheet uploaded for each vehicle. Once a car sells, staff want to confirm which sheet an ID belongs to and then remove it. The Claude Files API has a call for each step in the Python SDK:

```python
file = client.files.retrieve_metadata(file_id)
print(file)

client.files.delete(file_id)
```

`client.files.retrieve_metadata(file_id)` retrieves information about one specific file, which lets the staff screen display it before anyone confirms. `client.files.delete(file_id)` deletes that file from the workspace. In both calls, `file_id` is the `id` returned when the sheet was uploaded.

Deleted files cannot be recovered, so the confirmation step matters. A deleted file becomes inaccessible through the API shortly afterward, though it may persist in active Messages API calls. The app looks up `file_id` in its own vehicle records and never accepts one from a shopper.